A code file that the app reads itself and sends as message text on claude.ai never gets a file check, the Inference hooks upload screening in beta for Claude Enterprise. Plain text files sent that way, pasted text and voice text are handled alike. Storage may happen before the AI security server responds, and a long text may be visible to it only partly or not at all. What visibility exists comes from prompt checks, which is the reason to leave **Check prompts and tool calls** enabled.